**Q: I don't want to guess at Skill identifiers before using Agent Skills. Can my Python code ask the Claude API which ones Anthropic manages?**

Yes, through the Skills API. With a Python SDK client already set up as `client`, call `client.skills.list` and pass `source="anthropic"` to get the Anthropic-managed Skills. The entries are in the `data` attribute of the result, and each has an `id` and a `display_name`:

```python
skills = client.skills.list(source="anthropic")

for skill in skills.data:
    print(f"{skill.id}: {skill.display_name}")
```

Four Skills come back: `pptx`, `xlsx`, `docx`, and `pdf`, which correspond to PowerPoint, Excel, Word, and PDF. The snippet leaves out imports and client creation, so put those above it in your script.